Reopening a stored Claude conversation doesn't load every MCP App widget in its original sequence. Cells are mounted lazily as scrolling brings them into view, so a widget from an early tool call may start up later than one from a recent call. If copies compared the times at which they mounted, the early one would wrongly win. For this reason the supersession pattern uses a server-minted election key instead of a client timestamp.